Mailchimp Skills – Automations.app is a plugin listed in the Claude marketplace, where it can be added to Claude. According to its listing, it bundles 12 Mailchimp skills. They cover audience and consent, segmentation, email campaigns, automation flows, ecommerce, experiments, reporting and deliverability. The listing also includes Marketing API planning among the covered areas and describes that planning as read-only.